Approval for an Anthropic program doesn't tell Anthropic which Amazon Bedrock usage belongs to the approved organization. What closes that gap is a linked cloud account, meaning a cloud account whose administration the organization has proved, and for Bedrock the thing to link is the AWS account. The usual starting point is Anthropic's Verification Portal, where the account's ID is entered. An organization seeking Enterprise Frontier Safeguards (EFS) or zero data retention (ZDR) on Amazon Bedrock begins from AWS instead, and one that wants ZDR for its own use asks its account team how to begin.